**`pbcopy`, `xclip`, and `wl-copy` inside the Claude Code sandbox**

Clipboard utilities such as `pbcopy`, `xclip`, and `wl-copy` can fail to reach the system clipboard when Claude runs them in a sandboxed Bash command with Claude Code sandboxing turned on. After Claude pipes text to them, your clipboard may be unchanged. Listing `pbcopy *`, `wl-copy *`, or `xclip *` in `excludedCommands` does not, on its own, move such a piped call out of the sandbox.